Archiving a Workload Identity Federation (WIF) federation issuer (`fdis_...`) or service account (`svac_...`) through the Claude Admin API depends on what still points to it. As long as a live federation rule (`fdrl_...`) references the resource, the archive request returns `400`. The order that works is to archive the rule first, then the issuer or service account.